Eleven engineers at a bicycle-sharing operator can open the team vault entry that holds the credential their Slack tooling uses. One of them assumes that installing a new Claude add-on needs some second, higher permission, so the wide access seems harmless.

No second scope is required. Through the Claude Tag API (beta, Claude Enterprise organizations only), `write:claude_tag` is the only scope that an Enterprise Admin API key needs to put a plugin into a Claude Tag Bundle. A Bundle gives Claude tools in the Slack channels and workspaces that it's attached to, and it can load plugins, with components such as skills, hooks and MCP servers, into Claude's sessions. Adding a plugin therefore adds code to those sessions.

The fix is to limit who holds a key with `write:claude_tag`. The operator can cut the vault entry down to the few engineers who actually change the Bundle's plugins.